**What's the bookkeeping behind a robust custom tool client for Claude Managed Agents? I'd like to port the idea into our own TypeScript service.**

Anthropic's reference custom tool loop gets by with four collections:

```typescript
const seen = new Set<string>();
const calls = new Map<string, ToolCall>();
const states = new Map<string, string>();
const tasks = new Map<string, AbortController>();
```

`seen` records IDs of processed events. `calls` maps an event ID to its tool-call event, filled from `agent.custom_tool_use`, `agent.tool_use` and `agent.mcp_tool_use` (`ToolCall` is the union of those three event types). `states` holds a call's confirmation result, or `"closed"` after its result appears. `tasks` has one `AbortController` for each step that was started.

A call absent from `states` takes its state from the `evaluated_permission` field on its own event: `states.get(call.id) ?? call.evaluated_permission`.